The prefix check in preserved thinking verifies that the conversation ahead of a replayed `thinking` block has not changed, and it sets two rules for switching Claude models mid-conversation. First, wherever one model prefix-checks blocks that another model produced, requests to both carry identical `system` and `tools`. Second, thinking is never stripped at the switch. Changing the request's `model` field is not an edit, since that field is not part of the conversation record.